`anthropic-version` and `anthropic-beta` are the two optional headers of the Claude Tag Get Bundle endpoint, which retrieves one Bundle (a named set of access for Claude in Slack) in the Claude API's beta organization API. The first is a string, and the second is an array of AnthropicBeta values. An example request sends them like this:

```
anthropic-version: 2026-10-21
anthropic-beta: experimental-claude-tag-2026-10-21
```